A team planning the geography of a Claude Platform deployment has few options to weigh today. Model inference either stays on US-based infrastructure (`"us"`) or may run in any available geography (`"global"`), and no third value exists. Stored data has one possible location, `"us"`, which can't be edited after the workspace is made. Whichever inference location a request uses, it counts against rate limits that every geo shares. These are the current limitations of data residency, whose two settings are called inference geo and workspace geo.